An event-photography marketplace hosts everything on Amazon's cloud, and its PHP developer wants Claude to write gallery captions. She assumed there would be a single Amazon class to import, but her colleague's notes mention three.

The notes are right. The Anthropic PHP SDK offers three client classes for reaching Claude through AWS, and the choice follows the service that the marketplace uses:

- For Amazon Bedrock through `bedrock-mantle`, use `Anthropic\Bedrock\MantleClient`, created with `new MantleClient(awsRegion: ...)`.
- For Amazon Bedrock through `bedrock-runtime`, which is the `InvokeModel` API, use `Anthropic\Bedrock\Client` with `::fromEnvironment()` or `::withCredentials()`.
- For Claude Platform on AWS, use `Anthropic\Aws\Client`. This client is in beta and requires `aws/aws-sdk-php` as a soft dependency.

She first confirms which of the three services the account is set up for, then imports the matching class.